**Q: Can I add task budgets to any Claude API call today?**

Not to every call. A task budget, the advisory token budget that the model sees and paces itself against, comes with three conditions. The feature is in beta, it has a streaming requirement, and it is not available on every current Claude model.

Check that your model supports task budgets before wiring them into your code, and confirm the parameter shape and streaming requirement at the same time. Once it is in place, set the budget on the first request of each task, because a later change invalidates the cache. Also verify adherence on your workload, since the budget steers the model without stopping it.